Customers ordering custom cakes from a bakery's PHP storefront ask things like whether a three-tier order can be ready by Sunday. The page currently echoes every message Claude produces while it checks the oven schedule and prices, and shoppers see more than they need.

The tool runner in Claude's PHP SDK (beta) runs tools when Claude requests them and returns the results automatically. Its `runUntilDone()` method skips the intermediate messages and gives back the last one. With `$runner` created by `$client->beta->messages->toolRunner(...)`, the storefront needs only this:

```php
$finalMessage = $runner->runUntilDone();
foreach ($finalMessage->content as $block) {
    if ($block->type === 'text') {
        echo $block->text, "\n";
    }
}
```

The final message carries its content as blocks. Testing `$block->type === 'text'` picks out the text blocks, and `$block->text` holds the words the shopper should read.